Rafael's Windows app can already join online meetings, and his manager now wants small-group sessions added. With several interfaces to choose from, he is unsure what to write first.

The breakout rooms guide in the partner-built Zoom plugin, in Anthropic's knowledge-work-plugins repository, starts with a listener. In the Zoom Windows Meeting SDK, roles control breakout rooms, so the first step is to implement `IMeetingBOControllerEvent` to receive role assignment callbacks. The guide's example file, `BOControllerEventListener.h`, opens like this:

```cpp
#pragma once
#include <windows.h>
#include <cstdint>
#include <meeting_service_components/meeting_breakout_rooms_interface_v2.h>
#include <iostream>

using namespace ZOOM_SDK_NAMESPACE;

class BOControllerEventListener : public IMeetingBOControllerEvent {
```

Rafael should copy the header name exactly, including its `_v2` suffix, and use `ZOOM_SDK_NAMESPACE` as shown. The rest of the class overrides callbacks for gaining roles, losing roles and status changes.